# Exercise: predict the outcome of three deletes

An organization uses customer-owned storage, a feature of Enterprise Frontier Safeguards (beta), with Google Cloud Storage buckets. Each bucket has an External Storage, meaning Anthropic's record of it. An admin runs this Admin API call from the Python SDK once per record, changing only the ID:

```python
import anthropic

client = anthropic.Anthropic()

deleted = client.beta.organization.external_storage.delete(
    "estrg_01SDCCSbTxrXDpWc1phhtcfK"
)

print(f"id: {deleted.id}")
```

- **Record A** was registered last week and never activated. Its status is `pending_configuration`.
- **Record B** is `available` and has never served a workspace, but the organization's policy lists its bucket.
- **Record C** served one workspace for a month and has since been detached from it.

What happens in each case?

## Solutions

**A.** Anthropic deletes the record at once, and the script prints its `id`. An immediate delete is possible for never-used records, whose status is `pending_configuration` or `available`. Without code, the admin could find a destination marked **Needs setup** or **Ready** under **Storage destinations** in the Claude Console and select **Delete** in its row menu.

**B.** The request fails, and `error.details.error_code` reads `external_storage_in_workspace_policy`. The admin takes the bucket out of the policy in the Claude Console and repeats the call.

**C.** The request fails with `external_storage_in_use`. What counts is whether a workspace has ever used the bucket, not whether one is attached today. Detaching the last workspace leaves the status at `active` or `draining`, so the admin has to contact the organization's Anthropic account team.